A marketing specialist for an industry show looks after exhibitor recommendations on the ADITUS Evo platform. One recommendation is out of date, and an old matching setup from an earlier campaign is no longer wanted. He asks whether both can be removed through the team's AI assistant.

Both kinds of record have a deletion tool in the ADITUS Evo MCP connector, which connects AI assistants with the platform and is listed in the Claude marketplace:

```
delete_exhibitor_recommendations_by_id
delete_exhibitor_recommendation_matching_configurations_by_id
```

The first deletes an exhibitor recommendation, and the second deletes a matching configuration for exhibitor recommendations. Each works by ID, as the `_by_id` ending shows. The specialist's outdated recommendation calls for the shorter tool, while the old setup calls for the longer one. Deleting an exhibitor itself is a separate tool, `delete_exhibitors_by_id`.